**Checking the server against itself**

A chess-coaching platform wrote a test that fetches signing keys from the API, compares them with a copy fetched from the same API last month, and passes when they agree. A reviewer asks what that actually proves.

Both copies came through the same serving path. For the beta transparency log of Access Transparency events, Anthropic publishes the fingerprint of every key that signs checkpoints (the log's signed commitments to its entries) in a published key fingerprints table. The table sits outside the API, so the serving path cannot alter it. It decides legitimacy: a key that does not appear there is not legitimate, whatever `GET /v1/compliance/transparency_log/keys` returns.

The test should compare each locally held key with that table. This applies equally to keys saved from an earlier response and to keys pinned by tooling.